# Troubleshooting: Claude Code access in the Claude mobile app

These entries cover the Claude app for iOS and Android when it is used to reach Claude Code sessions.

**The navigation has no tab labeled Code.** First check whether the tabs are showing only icons. In that layout, Code is the square containing `< >`. Opening claude.ai/code/new on the phone is another entry point, and it starts a new Code session in the app. When the tab is absent altogether, your plan or your organization may not include these Claude Code features.

**The screen says "Not available in this app" or "Not available in a mobile browser".** Organizations can restrict access to the Claude mobile apps. Ask an Owner of your organization whether that restriction is in place.

**Your sessions cannot be reached after you sign in.** Compare the login on the phone with the one you use for Claude Code. It should be the same claude.ai account, and members of an organization should be signed in to the same organization as well.

**You use Claude Code with an Anthropic Console API key or through Amazon Bedrock.** Cloud sessions and Remote Control, the feature that connects the app to a session on your own computer, both require a claude.ai account. An API key from the Console does not reach them, and neither does a third-party provider such as Amazon Bedrock.

**You cannot find how to start a voice call.** The voice button sits beside the microphone in the message box of a session. Look for it while the box is empty, and tap it if it is shown.